Audio, video, display and carousel are the four Spotify ad formats that can be built from Claude with one marketplace plugin, according to its listing. Besides the ads themselves, the same tool builds the campaigns and the ad sets. This building work is done by Markifact's Spotify Ads MCP, offered in the Claude marketplace as Spotify Ads by Markifact, and the listing states that every change waits until the user approves it.